Blocking the interface, displaying a spinner and letting the user keep working are three options a Model Context Protocol (MCP) host application has while a request runs, and choosing among them depends on knowing the request's execution pattern. Merely annotating a request as slow would warn the host, yet leave it unable to check progress or collect the result afterward. This gap was one argument for a data-layer task primitive in SEP-1686 (created 2025-10-20), which is now a historical record of the design.